When a user joined an Anthropic organization is available to Terraform as an RFC 3339 datetime string in the attribute `added_at`. Four more read-only String attributes sit beside it: `email`, `id`, `name` and `role`. Together the five make up each entry of `items`, the list that the public beta Anthropic Terraform provider returns from its `anthropic_organization_users` data source.

```hcl
data "anthropic_organization_users" "members" {}

output "join_times" {
  value = data.anthropic_organization_users.members.items[*].added_at
}
```